One sandbox definition can serve a research agent today and a reporting agent tomorrow, even though the two have different system prompts, skills and tools. Claude Managed Agents allows this because the sandbox is defined separately from the agent and is reusable across agents. The configuration that defines it is the environment config, which a developer supplies together with an agent config when using Anthropic's hosted agent product.